System prompt and model are two settings that stay under your control in Claude Managed Agents (beta). The fields match the ones used with the Messages API, and their location is the agent definition. This Python call, for instance, sets `model` when the agent is created:

```python
agent = client.beta.agents.create(
    name="Task Runner",
    model="claude-opus-5-6",
    tools=[{"type": "agent_toolset_20260401"}],
)
```